`$client->files` is where the Claude PHP SDK uploads a file for use in Claude Managed Agents, with no `beta` segment in the path. The session that later mounts the file is created on a different object, `$client->beta->sessions`. The `upload()` method takes a `file:` argument built by `FileParam::fromResource()` from an open handle and a content type, and the returned object exposes the file ID as `$file->id`.

```php
use Anthropic\Core\FileParam;

$file = $client->files->upload(
    file: FileParam::fromResource(fopen('data.csv', 'r'), contentType: 'text/csv'),
);
echo "File ID: {$file->id}\n";
```